**If I pass my compaction request body to the token counting endpoint, does the `compaction` parameter do anything?**

Normally it does nothing. The Claude API's token counting endpoint ignores `compaction`, the parameter that asks for a conversation summary in on-demand compaction (beta, header `compact-2026-09-04`):

```json
{"compaction": {"type": "summarize"}}
```

There is one exception, and it involves async tools, whose `tool_result` blocks can have `status: "running"`. When a token counting request sets `compaction` and its `messages` contain such a block, it gets a 400 error. A Messages API compaction request receives the same error in that situation. So the parameter isn't entirely inert during counting if a running tool result is in the history.